**Q: I found the docs site for the Go MCP SDK. Can I swap in any language name to reach the others?**

That works for most of them, with three exceptions. The official Model Context Protocol (MCP) SDK documentation sites for C#, Go, Rust, Ruby, Java, PHP and Kotlin use `csharp`, `go`, `rust`, `ruby`, `java`, `php` or `kotlin` followed by `.sdk.modelcontextprotocol.io`. TypeScript and Python use short prefixes instead:

```
https://go.sdk.modelcontextprotocol.io
https://ts.sdk.modelcontextprotocol.io
https://py.sdk.modelcontextprotocol.io
```

Swift is the third exception. The Swift SDK is listed with only its GitHub repository, modelcontextprotocol/swift-sdk, so go there for it.